TL;DR is the first of the five sections in the `oncall-handoff` report template, which belongs to Anthropic's claude-tag-oncall plugin. It consists of two short sentences that a reader with no context can follow. Together they cover whether anything is degraded right now, what is most likely to page the incoming oncall next, and the one open item that person must not drop. The template adds a tone rule for it: "No jokes here."